**What a browser or computer action can return to Claude**

Ordinary client tools in the Claude API can return documents and search results, but members of the computer use and browser use toolsets cannot. Their `tool_result` content is limited to two block types, `text` and `image`. A browser use result has room for one more block, at most once per result, and tab-management members of that toolset send back nothing else. That block's type is `browser_state`.